A veterinary clinic's PHP reporting tool uses Claude to crunch appointment numbers. It builds a tool definition, then writes an audit line only if a certain setting is present on that object. Since the team upgraded, the line has stopped appearing and no exception shows up anywhere.

The cause is how v1 of the Claude API PHP SDK, the release for API version `2026-10-21`, stores enums. An enum case passed to `with()` is kept as the case's value, so searching the property for the case itself finds nothing:

```php
$tool = CodeExecutionTool20250825::with(allowedCallers: [AllowedCaller::DIRECT]);

// false in v1, and nothing throws
in_array(AllowedCaller::DIRECT, $tool->allowedCallers, true);

// the working check
in_array(AllowedCaller::DIRECT->value, $tool->allowedCallers, true);
```

Adding `->value` to the comparison restores the audit line. Because the failed check is silent, the team has to search the code for similar comparisons instead of waiting for an error.